New customers of Daniel's bookkeeping software sign up, receive one greeting and then hear nothing. He wants a series of messages that arrives on a schedule, takes a different path for different customers, and stops when it should. A second series would try to win back people who have gone quiet.

The `mailchimp-automation-flows` skill handles the planning. It ships in Mailchimp Skills – Automations.app, a Claude marketplace plugin, and its listing says it plans Mailchimp Marketing Automation Flows for welcome, onboarding, re-engagement and lifecycle messages "with clear timing, branches, and exit rules."

Those three elements line up with Daniel's wishes: timing sets when each message goes out, branches are the different paths, and exit rules decide when a contact leaves the flow. His signup series falls under welcome and onboarding, and his win-back series under re-engagement. He adds the plugin to Claude and uses the skill to plan both.